# Troubleshooting: Claude Calls Tools One at a Time on the Claude API

**Symptom.** A question needs two tools, such as a weather lookup and a time lookup. The first response contains only one `tool_use` block (Claude's request to run a tool), and the second request appears only after you send back the first result.

**Cause.** This is a choice the model can make. Current Claude models usually request multiple tools together when the prompt clearly calls for more than one, but certain prompts or models lead to sequential calls.

**Cost.** Each call that waits for an earlier result adds one request/response round trip.

**What the efficient exchange looks like.** In the recorded run of a Claude Cookbook recipe published March 5, 2025, `claude-sonnet-5-5` requested `get_weather` and `get_time` in the same turn. The client returned both `tool_result` blocks (the tools' outputs) in one user message, and the model gave its full answer in a single follow-up: "In San Francisco, CA it's 12:32 PM. The weather is sunny and 72°F."

**Checks.**
1. Confirm that the response really holds one call, by counting all blocks of type `tool_use` in the assistant turn.
2. Confirm that your client answers each of them with a matching `tool_result` and sends the results together in one user message.

**Possible remedy.** If the calls do arrive sequentially, the same recipe offers a batch tool: a meta-tool that wraps several invocations of your other tools for your code to unpack and execute together. It is meant to discourage this back-and-forth. The pattern is optional, so leave it out when the checks show that every call you need already comes in one turn.